Equipment specifications and instructions for standardized imaging do not have to appear in the trial protocol itself; they may be described in the study's MOP or in a separate SOP, documents that carry finer procedural detail. The protocol does need to name the particular imaging required and, where it is appropriate, explain what specialized imaging takes to perform. That split is set out under radiographic or other imaging assessments in Section 8.2 of the protocol template bundled with the clinical-trial-protocol skill in Anthropic's anthropics/healthcare repository.